**What do I gain from an Anthropic SDK over plain HTTP calls, and is Rust covered?**

*I usually skip vendor libraries.*

Anthropic's client SDKs for Claude come with three things built in: streaming, retries, and error handling. Using one means you get those features from the library. The SDKs are offered in many popular languages, including Python, TypeScript, C#, Go, Java, PHP, Ruby, and Rust. Rust is covered, with one condition: the Rust SDK is in beta. If your Claude integration is in any of these languages, look at the SDK before writing your own streaming, retry or error-handling code.